**`last_sync_read_sha`**

`last_sync_read_sha` is a plugin marketplace field in the Claude API's List Plugin Marketplaces response (Claude Enterprise only). It holds the commit read by the last synchronization attempt that reached the repository. The value does not prove that the content was accepted; `sync_status` shows that. Attempts ending in `failed_auth` or `failed_transient` do not alter it. It is null before any attempt has read the repository, and for marketplaces not synchronized from a repository.

```json
"last_sync_read_sha": "9fceb02d0ae598e95dc970b74767f19372d61af8"
```